Download links for a finished Zoom recording arrive in the webhook payload as an array named `recording_files`, inside `payload.object`. Every entry carries `file_type`, `download_url` and `id`. The Zoom plugin's Express.js webhook server example, in Anthropic's knowledge-work-plugins repository, logs the type and URL of each file and leaves the download call as a comment, pointing to recording-pipeline.md for that step:

```javascript
// downloadRecording(file.download_url, file.id);
```

The event that delivers this array is `recording.completed`.